To trim expenses between contracts, a video editor named Luis switched to a different Claude plan. He opened the Claude app, and his morning summary tile changed to "This widget isn't available for this account."

The message means his new plan doesn't include widgets. Custom widgets made with Claude for iOS are in beta on the Pro, Max, and Ultra plans, and after a change to a plan without them, the message appears the next time the app is opened.

Luis should also think about the scheduled task that supplied the summary. What happens to it depends on the new plan. If the plan has no scheduled tasks, the widget's task is saved but won't run. If the plan does have scheduled tasks, he should delete the task under Scheduled.